**Q: On Claude Max, does my week start counting from my first message, or from the day I subscribed? I'm trying to plan heavy work around it.**

Neither one sets the clock. The weekly usage limit on the Claude Max plan resets at a fixed time each week that is assigned to your account. That reset day and time stay the same no matter when you start using Claude or when your subscription began, and every cycle gives you your full weekly allowance. To plan around it, open Settings > Usage, which shows your next reset time.